**Clients, tasks and notes compared in the Nevis MCP connector**

The Nevis MCP connector lets people work with Nevis, a wealth management platform, from Claude. It does so through named tools, each built from the prefix `nevis_`, a verb and a record type. Clients, tasks and notes have five tools apiece, but the sets are not identical.

| Operation | Clients | Tasks | Notes |
|---|---|---|---|
| Create | `nevis_create_client` | `nevis_create_task` | `nevis_create_note` |
| Get | `nevis_get_client` | `nevis_get_task` | `nevis_get_note` |
| List | `nevis_list_clients` | `nevis_list_tasks` | `nevis_list_notes` |
| Update | `nevis_update_client` | `nevis_update_task` | `nevis_update_note` |
| Delete | none listed | `nevis_delete_task` | `nevis_delete_note` |
| List summaries | `nevis_list_client_summaries` | none listed | none listed |

Tasks and notes mirror each other exactly. Each has one tool to create, one to get, one to list, one to update and one to delete, so replacing "task" with "note" in any of the five task tool names gives the matching note tool.

Clients depart from that pattern in two ways. The connector's tool list has no tool for deleting a client, although a task or a note can be deleted. Clients also have a second listing tool: alongside `nevis_list_clients` sits `nevis_list_client_summaries`, which has no counterpart for tasks or notes. The missing delete tool and the extra list tool offset each other, which leaves all three groups at five.